Test transcripts for a brokerage app's Claude assistant pile up as plain-text logs, and nobody can tell which line came from the user, the model or a price lookup. The developer wants each conversation readable in an eval report.

An eval built with the claude-api skill's `/claude-api build-eval` command stores each conversation at `traces/<id>_rep<k>.json`, named by case id and repetition number. The file is a JSON list of turns in order, and each turn's `role` is `system`, `user`, `assistant`, `tool_call` or `tool_result`. A one-lookup conversation looks like this:

```json
[
  {"role": "system", "content": "You are a helpful trading assistant."},
  {"role": "user", "content": "What's AAPL trading at?"},
  {"role": "tool_call", "name": "get_quote",
   "content": "{\n  \"symbol\": \"AAPL\"\n}",
   "thinking": "Need the current price."},
  {"role": "tool_result", "content": "{\"price\": 187.42}"},
  {"role": "assistant", "content": "AAPL is trading at $187.42."}
]
```

The eval runner, the script that sends each case to the app, writes these files.